**Q: The Claude Desktop offline package for Linux takes about 3 GB, so 3 GB free should be enough to update it, right?**

That's too little. Keep 6 GB free on each Linux device for an update of the offline package. The figure of about 3 GB is the space that the package takes, and it doesn't cover an update.

An open app also affects how much space you get back. If Claude Desktop is open while the update installs, about 2.5 GB of the 6 GB stays in use until the app restarts. A device that still looks short on disk after an update may simply have an app that hasn't been restarted yet.